Before announcing a new in-house plugin to the whole hospitality group, Jonas, its Claude administrator on an Enterprise plan, wants proof that it arrived. He rolled it out both through organization settings on claude.ai and through Claude Code managed settings, so he checks each surface.

In claude.ai, he looks as a member would: open **Customize > Plugins** and see whether the plugin shows up. Where the sidebar has a **Plugins** entry instead, that is the place to open.

On a developer's machine, he asks a colleague to start Claude Code and run:

```
/plugin
```

The command lists the marketplace, meaning the repository that catalogs the organization's plugin, and the plugin itself. These two checks apply to rollouts of an organization's own plugin on Team and Enterprise plans.